An engineer at a flower-delivery startup filters the AWS activity trail for control-plane calls. Last week's workspace change is there, but none of the greeting-card prompts sent to Claude are.

CloudTrail sorts Claude Platform on AWS calls into two types. Management events are control-plane operations, and they include the workspace, external key and telemetry destination routes under `/v1/organizations/` as well as the `/v1/compliance/` routes. Data events are high-volume, data-plane operations: calls to `/v1/messages`, the batch routes, `/v1/models`, `/v1/files`, `/v1/skills`, `/v1/user_profiles`, `/v1/agents` and `/v1/sessions`.

The greeting-card prompts go through `POST /v1/messages`, which makes them Data events, so a filter on Management events will never match them. The path prefix alone does not settle the type, since the usage and cost actions, whose routes are under `/v1/organizations/analytics/`, are Data events too.